Automation Anywhere Code, a plugin in the Claude marketplace, includes four skills. They are `build`, which creates Automation Anywhere solutions in Control Room; `explain`, which writes a Process up as a Process Design Document in markdown; `improve`, which reviews, records and shares what the plugin has learned; and `onboarding`, which connects the `build` skill to a Control Room tenant.